If an Admin on a Claude Team or Enterprise plan wants public projects or a custom integration turned on, they cannot do it themselves, and a User cannot either. Native integrations and capabilities carry the same restriction. The request has to go to someone holding the Owner role or to the organization's Primary Owner.